**Q: After an `insufficient_scope` challenge, my MCP client re-authorizes with exactly the scopes from the header. Afterwards, calls that worked earlier start failing. Isn't the challenge supposed to be the full list?**

It isn't. The `scope` value in a challenge describes what the current operation needs, and a Model Context Protocol (MCP) server is not required to repeat scopes granted earlier. Accumulating scopes across operations is the client's job.

In step-up authorization, the flow for getting a token with more scopes, the MCP authorization specification (version 2026-07-28, HTTP-based transports) has the client compute the union of its previously requested scope set and the scopes from the current challenge. If the challenge says `scope="files:write"`, request `files:write` together with everything you requested before. This preserves previously granted permissions when servers emit per-operation scope challenges per RFC 6750 Section 3.1.